A weather-modelling lab already runs its agents' sandboxes on its own compute cluster, and its systems engineer now asks whether the rest of the agent service can sit on that cluster too, so that one team operates everything.

That is what self-hosted Claude Managed Agents offers. Anthropic launched it on November 12, 2026, and it went beyond self-hosted sandboxes: the customer runs the whole Managed Agents service on its own infrastructure and stores agents, sessions, and session history there. Model requests still leave the server for a model provider, which is Anthropic by default and can be another provider of the customer's choosing.

Access is by request. The engineer's next step is to contact the lab's Anthropic account team and ask for self-hosted Claude Managed Agents.